A news-digest service summarizes hundreds of articles overnight with Claude Fable 5.2 through the Anthropic PHP SDK. In the morning a few summaries are missing. The developer had assumed that a declined article would be passed to some other model automatically.

That happens only when the request asks for it. Refusal fallbacks on the Claude API, which retry a refused request on another model, are opt-in. Without them, a refused request simply stops, with `stopReason` set to `'refusal'`. To opt in on the server side, the job uses the beta messages call with the `fallbacks` parameter and the beta header `server-side-fallback-2026-07-01`.

```php
$message = $client->beta->messages->create(
    model: 'claude-fable-5-2',
    maxTokens: 16000,
    messages: [['role' => 'user', 'content' => $article]],
    fallbacks: [['model' => 'claude-opus-4-8']],
    betas: ['server-side-fallback-2026-07-01'],
);
```